Better-designed features that fit into existing code are the outcome that one Anthropic plugin's README promises from holding off on implementation. Rather than jumping straight into code, the user is guided through four activities: learning the codebase, asking clarifying questions, designing an architecture, and ensuring quality. The plugin built around this approach is the Feature Development Plugin, found under `plugins/feature-dev` in the `claude-plugins-official` repository.